The stop reason of a Claude response on Amazon Bedrock explains why the model stopped generating. Values it can take include "tool_use", "end_turn", "max_tokens" and "stop_sequence". In that order, they signal a wish to call a tool, a completed response, a hit on the output limit, and a match with a stop sequence supplied by the developer. Python code finds the value at `response["stopReason"]`.